An IT administrator at a tutoring company is preparing a server for a service that will receive live lesson transcripts from Zoom calls. Before the developers arrive, he needs to know which runtime version to put on the machine and which packages to pull in.

The SDK Quickstart in the RTMS skill of the partner-built Zoom plugin (anthropics/knowledge-work-plugins repository) answers both. The official `@zoom/rtms` SDK, which receives Zoom's RTMS meeting media, requires Node.js 20.3.0 or later, and Node.js 24 LTS is the recommended version. A server running anything older than 20.3.0 falls below the requirement, so he installs 24 LTS. One npm command then adds the SDK together with `express`:

```bash
# Requires Node.js 20.3.0+ (24 LTS recommended)
npm install @zoom/rtms express
```